**Retrieving Claude API spending programmatically**

To pull spending for a period from code, you need an Admin API key (it begins with `sk-ant-admin` and comes from the Claude Console) plus a start and an end time. Write both times in the `%Y-%m-%dT%H:%M:%SZ` pattern, pass them as `starting_at` and `ending_at`, and send them by GET to `https://api.anthropic.com/v1/organizations/cost_report`. That URL is the Cost API, one of the two main endpoints of Anthropic's Usage & Cost Admin API. In Python with `requests`:

```python
import requests

def get_costs(admin_api_key, start_time, end_time):
    url = "https://api.anthropic.com/v1/organizations/cost_report"
    headers = {
        "anthropic-version": "2023-06-01",
        "x-api-key": admin_api_key,  # sk-ant-admin...
        "Content-Type": "application/json",
    }
    params = {
        "starting_at": start_time.strftime("%Y-%m-%dT%H:%M:%SZ"),
        "ending_at": end_time.strftime("%Y-%m-%dT%H:%M:%SZ"),
    }
    response = requests.get(url, headers=headers, params=params, timeout=30)
    response.raise_for_status()
    return response.json()
```